Developers on Nadia's team keep connecting Claude Code to whatever tool servers they find. She wants only the GitHub one approved and the filesystem one blocked, without policing each laptop.

On Claude Enterprise, three Claude Code managed settings control MCP servers. `allowedMcpServers` allows only approved servers, matched by name, command or URL pattern. `deniedMcpServers` blocks specific servers. Setting `allowManagedMcpServersOnly` to `true` makes only the managed allowlist apply.

```json
{
  "allowedMcpServers": [{"serverName": "github"}],
  "deniedMcpServers": [{"serverName": "filesystem"}],
  "allowManagedMcpServersOnly": true
}
```

That last setting treats the two kinds of list differently: it restricts the allowlist to the managed one, while deny lists still merge from all sources. An Owner or Primary Owner can set this in the admin console, or IT can push it as `managed-settings.json`.